Starting, progressing, finished and overdue are the four completion states that Claude can track for academy courses, whether across the whole organisation, for one course, or at the level of an individual user. Alongside progress, Claude can read what learners said in their feedback and can list and inspect the courses themselves. All of this comes from the Oneteam connector for Oneteam's Employee Experience Platform, which offers tools such as `get_academy_progress`, `get_course_feedback`, `get_academy_course` and `list_academy_courses`.